A QA engineer is testing an agent that works through a desktop invoicing program. In the full screenshot, the tax line at the bottom of a form is too small to read, and she wants a closer look at that one corner.

The computer toolset in the Claude Messages API has a member for this, called `zoom`. Its input type, `ComputerZoomInput`, takes a screenshot of a rectangular region. The crop is then scaled up to fill the image budget, which is what makes fine details legible. The call appears as a `tool_use` block with `name: "zoom"` and `toolset_name: "computer"`. With its `id` and `caller` fields omitted, a zoom call looks like this:

```json
{
  "type": "tool_use",
  "name": "zoom",
  "toolset_name": "computer",
  "input": { "region": [600, 500, 900, 650] }
}
```